Async tools in Claude Managed Agents, a beta feature that lets an agent work while its tool calls run, support 14 models on the Claude API and on Claude Models on Google Cloud (Anthropic managed): `claude-fable-5-2`, `claude-mythos-5-2`, `claude-fable-5-1`, `claude-mythos-5-1`, `claude-fable-5`, `claude-mythos-5`, `claude-opus-5-6`, `claude-opus-5-5`, `claude-opus-5`, `claude-opus-4-8`, `claude-sonnet-5-6`, `claude-sonnet-5-5`, `claude-sonnet-5`, and `claude-haiku-5-5`. Claude Platform on AWS offers the same list without the Claude Mythos models.